**The `type` and `name` fields of a tool search entry**

`type` and `name` are the two fields that declare the tool search tool in a Claude API `tools` array. The `type` carries a date suffix and the `name` does not. Each variant has its own pair:

```json
{ "type": "tool_search_tool_regex_20251119", "name": "tool_search_tool_regex" }
```

```json
{ "type": "tool_search_tool_bm25_20251119", "name": "tool_search_tool_bm25" }
```

Either entry lets Claude 4.5 and later models search a catalog of tools and load the matches on demand. `defer_loading: true`, the setting that holds other tools back until they are discovered, must never be placed on this entry.